The maximum limit of Claude Platform's legacy usage report is the largest number of time buckets (fixed aggregation intervals) allowed at a given granularity. On `/v1/organizations/usage_report/messages` it differs for each width:

| Granularity | Maximum limit |
| --- | --- |
| `1d` | 31 buckets |
| `1h` | 168 buckets |
| `1m` | 1,440 buckets |

This endpoint is part of the Usage and Cost API, which is supported for Claude Console organizations. New integrations should use the Usage and Cost Analytics API, which is in beta.